**One long script, no verdict yet**

Most of the work in a Claude Managed Agents session looks done, yet nothing has been evaluated. If the session uses async tools, look at whether the agent still has a script open, for instance one whose tool call has not finished. Evaluation goes ahead only after the last script is no longer open, or after a stop brings the turn to an end. That rule governs the timing of outcome evaluations.